Approval requests and refused actions can appear in Claude Desktop on an LLM gateway even on a device with **Server-side Auto mode checks** turned off. This happens once Claude Code's built-in safety check has ended for all organizations, on February 16, 2027. Turning the setting off used to route Auto mode's review of Claude's actions to that built-in check instead of the model provider, but neither this setting nor any other restores the check after it ends.